**Per-case token count in a model-graded eval**

The per-case token count for a model-graded eval of a Claude app adds four quantities: the app's input tokens, the app's output tokens, the judge's input tokens and the judge's output tokens. The judge is the model that grades each response. The count is measured from the rows written by the pilot (trial) run, and its spread is reported per case as `min / median / max`, since a mean alone is not enough.